**Q: I assumed that once Claude fetches my math lesson from a link, the `k12-lesson-differentiation` skill can skip the standards work and go straight to the tiers. Is that how it runs?**

No. The math reference for this skill, in Anthropic's k12-teacher-skills repository, states that fetching a lesson by URL "completes Step 1 only" and does not replace standards grounding. After the fetch, Claude is told to continue to Step 2, "Ground in standards". The reference describes skipping Step 2 after a URL fetch as "the same critical failure as skipping it for an uploaded lesson." A linked lesson and an uploaded lesson therefore both have to go through the standards grounding step.